**Moving a refused conversation to a second model from your own code**

An application built on the Claude API can deal with a refusal without leaving the switch to the server. Its code notices that the first model refused, then submits that request again to a different model. From then on, the conversation stays with the second model. Because the detection and the resend both live in the application, this Claude Platform approach is a client-side retry of the refused request.